# Chain of Thought Prompting and Extended Thinking

Chain of thought (CoT) prompting asks a model to reason step by step before it gives an answer. Anthropic's article "Best practices for prompt engineering for 2026," dated November 10, 2025, sets this manual technique beside extended thinking, a Claude feature that automates structured reasoning. Its selection guide lists extended thinking for Claude 4.x. When the feature is available, the article says, it is generally preferable to manual CoT. The two approaches are complementary, not mutually exclusive, and an explicit CoT prompt can still benefit a complex task when extended thinking is available.

Four situations call for manual CoT, according to the article. Extended thinking may be unavailable, and the example given is the free Claude.ai plan. The prompt's author may need transparent reasoning that can be reviewed. The task may require multiple analytical steps. Finally, the author may want to be sure that the AI considers specific factors.

The article describes three common implementations, each illustrated with a request for personalized donor emails for a Care for Kids program.

- **Basic** CoT simply adds "Think step-by-step" to the instructions.
- **Guided** CoT names the reasoning stages. The sample asks first what messaging might appeal to the donor given their donation history, then which aspects of the program would resonate, and only then for the email.
- **Structured** CoT uses tags to keep the reasoning apart from the final answer.

The structured sample reads:

```
Think before you write the email in <thinking> tags. First, analyze what messaging would appeal to this donor. Then, identify relevant program aspects. Finally, write the personalized donor email in <email> tags, using your analysis.
```